**Q: I'm setting up our hiring team on Darwinbox in Claude. Are there actual tools for tagging candidates and assigning people to new joiners?**

Yes. Darwinbox's MCP server, as listed in the Claude marketplace, includes these recruitment and onboarding tools:

```
darwinbox_add_candidate_form
darwinbox_add_candidate_tags
darwinbox_are_shortlist_screen_enabled
darwinbox_blacklist_candidates
darwinbox_assign_recruiter
darwinbox_assign_buddy
darwinbox_assign_manager
darwinbox_assign_onboarding_spoc
darwinbox_assign_verification
darwinbox_activate_employee
```

The tagging tool is `darwinbox_add_candidate_tags`, and five tools share the `darwinbox_assign_` prefix. Each team member's available tools depend on the modules and tool visibility configuration your organization has enabled for them, and every action runs with that person's existing Darwinbox role permissions.